Users of a bedtime-story app stare at a spinner until Claude has finished the entire tale. The developer wants the server to start receiving the response while it is still being written.

The Anthropic TypeScript SDK supports streaming, in which the response arrives as a sequence of events delivered through Server-Sent Events (SSE). To turn it on, add `stream: true` to the usual `client.messages.create` call. The awaited result is then something to loop over with `for await`:

```typescript
const client = new Anthropic();

const stream = await client.messages.create({
  max_tokens: 1024,
  messages: [{ role: "user", content: "Tell a story about a sleepy fox." }],
  model: "claude-opus-5-6",
  stream: true
});
for await (const messageStreamEvent of stream) {
  console.log(messageStreamEvent.type);
}
```

Each event carries a `type`, which the loop above prints. The story server can inspect that value to decide how to handle each event.